Subagents and skills are the two building blocks for a custom code reviewer in Claude Code. You can write a reviewer subagent, or you can write a review skill. Either goes further than adding project rules to a `REVIEW.md` file, which gives the built-in `/code-review` command rules to follow. A project or personal skill named `code-review` replaces that built-in command.